**Framework comparison for the Zoom Video SDK UI Toolkit**

The Zoom Video SDK UI Toolkit, a prebuilt video interface for the web, is described as framework agnostic by the ui-toolkit skill of the partner-built Zoom plugin in Anthropic's knowledge-work-plugins repository. The skill describes two usage modes: Composite, where one container holds the full UI, and Components, where the app uses individual UI pieces. What varies by framework is the official sample to study and the trouble spots to expect.

| Framework | Zoom's official sample on GitHub | Sample's key features | Trouble spots named by the skill |
|---|---|---|---|
| React | videosdk-zoom-ui-toolkit-react-sample | Hooks, TypeScript | SSR, hydration, cleanup |
| Vue.js | videosdk-zoom-ui-toolkit-vuejs-sample | Composition API | Reactivity, lifecycle |
| Angular | videosdk-zoom-ui-toolkit-angular-sample | Services, Guards | Module imports, AOT |
| JavaScript | videosdk-zoom-ui-toolkit-javascript-sample | Vanilla JS | None listed |
| Next.js | None listed | None listed | App Router, basePath |

In the table, SSR stands for server-side rendering and AOT for ahead-of-time compilation. The basePath setting applies when a Next.js app is deployed under a subpath, and the skill says API routes must then be fetched with the full path.

A fifth official repository deals with authentication rather than a front-end framework. The videosdk-auth-endpoint-sample repository covers Node.js generation of the JWT (JSON Web Token), which the skill requires to be created on the server so that the SDK secret is never exposed client-side.